**Q: Find and replace shortcut in Claude Sheets? And why did it skip my dropdown cells?**

Press Ctrl+H, or Cmd+Shift+H on Mac. In Claude Sheets, the beta spreadsheet built into Claude, this finds and replaces text in the current tab or in the cells you've selected.

The skipped cells are expected behavior. Find and replace can't change formula results, dropdowns, or checkboxes, so a value chosen from a dropdown or calculated by a formula stays as it is.

For other shortcuts, select a cell and press Ctrl+/ (Cmd+/ on Mac), which shows the full list of keyboard shortcuts.